**Where files go in a cloud Cowork task, and where the app said so**

When Claude uses files in a cloud Cowork task, those files are processed on Anthropic's servers and so do not stay only on the user's computer. Claude Desktop began stating this at the moment of asking for a folder in the release dated 2026-07-21. Version v1.24012.0 put the notice into the folder access prompts shown for cloud Cowork tasks.